A documentation writer named Tomás opens a pull request fixing three typos, all typed by himself. The repository has a gate for AI-written code, and he wonders how it decides whether his change is covered.

The gate is Agent Approval Check, a GitHub Action from anthropics/claude-code-action. Whenever a pull request is opened, pushed to or commented on, it first looks for agent activity. It scans the PR's commits, its author and its reviews for the configured agent identities. An agent can show up in three ways: a committer email that marks a commit as agent-authored, a bot login, or an `APPROVED` review from a bot. If none of these is found, the action posts `success: No agent activity` and stops. Tomás's pull request has only his own commits and no bot review, so it gets that status and no approvals are counted.